The response of List Bundle Domains, a beta Claude Tag endpoint of the Claude API, has two fields. `data` is an array of `BetaClaudeTagBundleDomain` objects: the Bundle Domains on the current page, newest first, which describe the hosts that the Bundle allows or blocks. `next_page` is a string or null. It holds the cursor for the next page and is null on the last page.